**Q: I just told Claude "ship it means deploy to production." I'm new to the productivity plugin, so where does a definition like that end up?**

It belongs in `memory/glossary.md`. The memory-management skill in Anthropic's productivity plugin treats phrases such as "remember this" or "X means Y" as the cue to add memory. For glossary items, meaning acronyms, terms and shorthand, it tells Claude to add the entry to `memory/glossary.md`, the complete list of workplace language.

A second step is conditional. If the term is frequently used, Claude is also to add it to the Quick Glossary in `CLAUDE.md`, the short working-memory file that gets checked first. A term that comes up only now and then goes in the glossary file alone.